Writing a draft, sending a message or answering one in RingCentral Team Chat can happen straight from a Claude conversation, whether the message belongs to a team or to a direct conversation. These three actions, drafting, sending and replying, make up the messaging feature of RingCentral Chat, a Beta plugin from the Claude marketplace that connects Claude to RingCentral Team Chat.